**Compaction parameter and `thinking_mismatch_allowed` (Anthropic TypeScript SDK 0.126.0)**

The compaction parameter and signed compaction blocks were added to the Anthropic TypeScript SDK as a beta feature in version 0.126.0, released on 2026-09-15. `thinking_mismatch_allowed` entries in `input_transformations` arrived in the same version and were also beta. A third addition, which carried no beta label, was a set of enum types for the workspace data-residency geo fields.